**I went through the hosts and client names for both Google Cloud offerings and my code matches none of them. It just uses an Anthropic API key. What am I on?**

If the code calls `api.anthropic.com` with an API key, you use neither offering. Claude Models on Google Cloud (Anthropic managed) and Claude Models on Google Cloud (Google managed) both use Google Cloud credentials, and they have other hosts: `claude.googleapis.com` for the first and Agent Platform hosts such as `aiplatform.googleapis.com` for the second. Your calls can be moved from your existing Anthropic organization to Claude Models on Google Cloud (Anthropic managed), which uses the same request format as the Claude API.